**Preparing a drawing for a plant floor map**

A plant whose layout exists only as a DWG or another CAD file needs a PDF or image export, because CAD files cannot be read directly when building the map. Drawings with a mezzanine or more than one floor also need splitting: setup begins with the main floor, requests floors one at a time, and does not yet support the others. Both constraints are written into the floor-view setup of the `daily-production-report` skill in Claude for Manufacturing, which has Claude explain each one to the user.